**Q: Which pages of my site does smb-onboard fetch?**

The homepage, plus a few pages linked from it. In Anthropic's Small Business plugin, the website-research reference for the smb-onboard skill lists five kinds of page Claude should look for beyond the homepage: about, services or products, pricing, locations, and contact. Claude is told to fetch one of these only when it exists and the homepage links to it. The instructions say three or four pages in total is enough and state plainly that "this is not a full site crawl."